Some organizations on a seat-based Claude Enterprise plan may prefer that members not ask Admins for usage credits after reaching their included usage limit. An organization owner can block those submissions with one switch, found by scrolling to the bottom of the page it appears on and turning it off. The setting is named Usage credit requests.